Hours into migrating a hotel booking site with Claude Fable 5, a developer sees the turn end on "I'll now run the tests," and nothing runs. Later the model asks permission for a step it already has enough information to take.

This is early stopping, an occasional behavior of Claude Fable 5 deep into long sessions: a text-only statement of intent without the tool call, or a needless request for permission. Replying "continue" or "go ahead and do it end to end" is enough. To define when pausing is appropriate, she adds a checkpoint instruction to the prompt:

```text
Pause for the user only when the work genuinely requires them: a destructive or irreversible action, a real scope change, or input that only they can provide. If you hit one of these, ask and end the turn, rather than ending on a promise.
```